**Q: Zoom Phone call handling subsettings. What are the usual names?**

Four common ones appear in `call-handling-patterns.md`, the call handling reference in the phone skill of the partner-built Zoom Plugin for Claude. A subsetting is one part of an extension's call handling settings, and the listed names are:

- `custom_hours`
- `holiday`
- `call_handling`
- `call_forwarding`

The file marks `call_forwarding` as user-focused, and it is the only one of the four with such a note. That note matters because the API supports auto receptionists and call queues as extension targets in addition to users. The file labels these four as common subsettings and does not claim that they are the complete set.